An on-call runbook at a public library consortium needs a short guide to reading the output of a manual certificate renewal. The consortium's Claude Enterprise MCP tunnel lets Claude query the shared catalog, and the tunnel's setup component issues its server certificate.

The renewal log has three outcomes to cover. `certificate renewal completed successfully` means a new certificate was issued. `not yet due for renewal; skipping` means the current one has more than 30 days left, so nothing changed. Either `setup did not finish the change to a new CA` or `run init first` means that setup has to run before the renewal is tried again.

For that last outcome, the runbook notes who created the certificate authority (CA). A CA from the setup component needs setup run with a new token, and a CA that the consortium created needs no token.